**One day per request for Claude Code usage metrics**

Each call to the Claude Code Usage Report in the Claude API (`GET /v1/organizations/usage_report/claude_code`, a beta endpoint) covers exactly one UTC day. A developer who wants a week of Claude Code metrics therefore queries seven separate dates, because the endpoint does not return a range. The day is chosen with a date such as `2026-07-01`, in YYYY-MM-DD form and interpreted as UTC, and the query parameter that carries it is the mandatory `starting_at`.